**"Your receipt from Anthropic" emails**

"Your receipt from Anthropic" is the subject line to search for when looking for a past Claude API invoice in an email inbox. Anthropic sends the invoice automatically after each charge, and it goes to the billing email address registered for the account. Searching that mailbox for the phrase brings up the invoices that were emailed earlier.